# Replacing `curl`-era habits in Managed Agents inventory scripts

Scripts ported from `curl` to the Anthropic CLI, `ant`, often keep pipeline stages that the CLI's own flags cover. The examples use the `beta:agents` commands, whose `beta:` prefix sets the `anthropic-beta` header.

**Old habit: extracting IDs with a separate tool.** Adding `--transform id -r` to a list command prints one bare ID on each line, which is the shape `xargs` consumes.

**Old habit: `| head -n 3`.** The `--max-items N` flag bounds the result set, so `head` is unnecessary. List endpoints auto-paginate, and `--limit` only sets the server page size, so it is not a substitute.

```sh
ant beta:agents list --transform id -r --max-items 3 |
  xargs -n 1 ant beta:agents retrieve --agent-id
```

**Old habit: copying an ID by hand into the next request.** A shell variable carries it from one command to the next:

```sh
FIRST=$(ant beta:agents list --transform id -r --max-items 1)
ant beta:agents:versions list --agent-id "$FIRST" --transform '{version,created_at}' --format jsonl
```

The first line stores a single agent ID. The second prints that agent's version history as JSON lines, each holding `version` and `created_at`.

**Old habit: parsing error bodies separately.** The failure path has a matching flag, `--transform-error`:

```sh
ant beta:agents retrieve --agent-id bogus --transform-error error.message -r
```

Only the error message is pulled from the body, while the request's method, URL and status are written to stderr. Check the installed version before deciding which stream to read the message from. Starting with `ant` 2.17.0 it joins those details on stderr, and earlier versions wrote it to stdout.